# Worked example: a Claude Code session under `input_tagging: last_message`

A Claude apps gateway running Claude Code v2.1.316 or later has this Amazon Bedrock upstream. The `input_tagging` key makes the gateway add the input tags that the guardrail's prompt attacks filter needs.

```yaml
upstreams:
  - provider: bedrock
    region: us-east-1
    auth: {}
    guardrail:
      id: gr-abc123
      version: "1"
      input_tagging: last_message
```

**A blocked prompt.** A developer sends a prompt in Claude Code, and the gateway tags the `user` messages since Claude's last reply. The guardrail blocks it.

**The follow-up.** The developer types something else. Under `last_message` this next prompt can pass, and Claude then receives the blocked prompt as part of the conversation. Under `user_messages`, `all_messages` or `all_messages_and_system`, later prompts in the session could be blocked as well, until the developer removed the blocked prompt.

**A tool call.** Claude calls a tool to read a file. A tool call counts as a reply, so "since the last reply" now starts there. If the `user` messages after that point hold no text to tag, the gateway tags the mid-conversation system messages since that reply instead.

**The file's contents.** They come back as a tool result, the part of a request that holds what Claude's tools return, such as file contents and web pages. Don't rely on the guardrail to evaluate it: in Anthropic's testing, a word filter didn't evaluate tool results, with or without tags.

**Tokens and caching.** In Anthropic's testing, the tags added no input tokens, and a tagged session kept its prompt cache reads from one prompt to the next.